To give @Claude a new integration, an admin starts on claude.ai, goes to admin settings and opens **Claude in Slack**. The next choice is which identity profile should carry the integration. With that profile selected, the admin adds the needed item from **Connections**, which are authenticated links to external services, or from **Presets**, which are one-click integration templates. If the provider prompts for consent, the admin completes that flow last. This sequence is the procedure for installing a connection or preset in the claude-tag-troubleshoot plugin's `config-guide` skill.